A buyer comparing supplier bids gets advice from Claude but keeps the choice. Claude is told to put forward either one bid at each priced order quantity, called a quantity break, or one bid for the whole event, and to set out the case for it alongside the points against it. This division of roles belongs to step 13 of the supplier-quote-request skill, part of the Claude for Manufacturing plugin in anthropics/claude-plugins-official, where it is headed "Recommend, never award".